`bundle_id` changes position across the beta Claude Tag bundle methods of the Anthropic Python SDK. In methods that act on one credential, domain or target, the item's own ID comes first and `bundle_id` is keyword-only, as the `*` in `retrieve(credential_id, *, bundle_id)` indicates. In `create` and `list`, `bundle_id` is the first argument instead. The example assumes an SDK `client` and request parameters in `params`.

```python
creds = client.beta.organization.claude_tag.bundles.credentials

creds.retrieve(credential_id, bundle_id=bundle_id)  # keyword-only
creds.create(bundle_id, **params)                   # first argument
creds.list(bundle_id)                               # first argument
```